**I added `billing_group_tag` to `gateway.yaml` and redeployed this morning. That takes effect for everybody right away, doesn't it? Some people's events still have no group.**

It doesn't reach existing sign-ins immediately. If a developer's `spend.metered` events on the Claude apps gateway show neither `billing_group` nor `billing_group_ignored`, and that developer signed in before you set `billing_group_tag`, have them run this in Claude Code:

```
/login
```

Signing in again picks up the change. You can also wait up to `session.ttl_hours` for their sign-ins to renew. The `billing_group_tag` key lives in the gateway's `admin:` block and holds a short label such as `team`. Should the group still be missing afterward, verify the developer's `attributionProject` setting, folder trust, and that they run v2.1.327 or later.